**Q: We've vetted a handful of connectors for Claude Code. How do I make that the approved set, and are there any that get around it?**

Two settings handle this, as described in Anthropic's enterprise guide to securing coding agents (November 23, 2026). `allowedMcpServers` sets an approved list of connectors, and in the baseline configuration developers can add to that list. To lock it, set `allowManagedMcpServersOnly`, after which only the admin's list counts.

One group of connectors does bypass it. Connectors delivered by the desktop app skip this list, and they are limited in organization connector settings instead. An admin who wants to restrict both kinds needs to configure both places.